**I already have working Messages API calls to Claude. How do I restructure them to submit many at once as a batch?**

Wrap each call in a small object and pass the list as the `requests` parameter when you create a batch with the Message Batches API. Every item has two parts. `custom_id` is a unique label that identifies the request, and `params` holds the standard Messages API parameters you already send, such as `model`, `max_tokens` and `messages`.

One item in the list has this shape:

```json
{
  "custom_id": "ticket-1042",
  "params": {
    "model": "claude-opus-5-6",
    "max_tokens": 1024,
    "messages": [
      {"role": "user", "content": "Summarize this ticket: the export button is greyed out."}
    ]
  }
}
```

The batch is processed asynchronously, with each request handled independently of the others.